A backend team already has a web service that decides which commands are acceptable, and they want Claude Code to consult it before running tools. Their first version answers `403` to refuse, and the tool calls run regardless.

An HTTP hook is the right feature: Claude Code sends the event's JSON context to an endpoint as the POST request body. Such hooks signal results with HTTP status codes and response bodies instead of exit codes and stdout. A non-2xx status such as `403` is only a non-blocking error, which is why the calls went through.

To block a tool call or deny a permission, the service returns a 2xx response with a JSON body containing the appropriate decision fields for the event. These are the same fields that a command hook prints to stdout.